Having written one client that fetches Claude chat records, a developer at a seed and fertilizer cooperative assumes that screening prompts will be a second client, looping and asking Anthropic for pending messages to approve.

The two Claude Enterprise features run in opposite directions. With the Compliance API, the cooperative's code calls Anthropic's API and retrieves records such as chats, files, and users. With Inference hooks, Anthropic is the caller and the cooperative builds the side that answers.

That side is the AI security server, an HTTPS service run by the organization or its security vendor. Anthropic sends an HTTPS `POST` carrying the conversation transcript to the configured endpoint, and the server responds `allow` or `deny` within the verdict timeout, 5 seconds by default. Once the organization generates its signing secret, requests are signed according to the Standard Webhooks specification, so the server can verify the sender.